Web access is on by default once an agent in Claude Managed Agents is given the prebuilt toolset without overrides. Eight built-in tools get enabled in that case, including the one that searches the web and the one that fetches URLs. The entry responsible looks like this:

```json
{ "type": "agent_toolset_20260401" }
```

Starting with web access off is the advised approach, and it requires an explicit `configs` entry with `"enabled": false` for each of `web_search` and `web_fetch`.